**Q: Got `stop_reason: "refusal"` from Claude Haiku 5.5 in a batch of extraction jobs. What produced it, and which setting passes those requests to a backup model?**

That stop reason comes from the safety classifiers on Claude Haiku 5.5, which can end a request with `stop_reason: "refusal"`. No setting will reroute it, because this model has no server-side fallback: the platform won't hand a refused Claude Haiku 5.5 request to another model for you.

Handling it is therefore up to your application. Check `stop_reason` on each response before you treat the result as extracted data, and give the `"refusal"` value its own code path, for example by recording the job as refused and setting it aside for review.